**Q: My plan was to call `.with_raw_response`, look at the headers, and only afterwards decide whether to download the body. Will that work in the Anthropic Python SDK?**

Not for an ordinary call. By the time a `.with_raw_response` call returns, the SDK has read the full body, so there's no download left to decide on. The exception is a method that streams its result, such as a call made with `stream=True`.

For control over the timing, switch to `.with_streaming_response`, which reads the body only when you call a method such as `.read()`, `.iter_lines()`, or `.parse()`:

```python
from anthropic import Anthropic

client = Anthropic()
with client.messages.with_streaming_response.create(
    max_tokens=1024,
    messages=[{"role": "user", "content": "Hello, Claude"}],
    model="claude-opus-5-6",
) as response:
    print(response.headers.get("request-id"))  # body not read yet
    message = response.parse()  # body is read here
```

The `with` block is required so that the response is reliably closed.